Planning the next sprint, engineering lead Viktor sees a request from a developer: extra days and budget to set up automated scoring for the prompt that has Claude draft insurance quote explanations. Viktor wonders why a few manual tries would not do.

The request describes an evaluation pipeline, which runs a prompt through automated testing and scores it so that the team can iterate based on objective data. The tradeoff is direct. This route requires more work and cost upfront than testing once or testing a few times, and in return it gives much more confidence in the prompt's reliability. The cheaper routes leave the prompt exposed to user inputs that nobody anticipated. If Viktor approves, the workflow is to run the prompt through the pipeline, read the score, revise the prompt according to the data and score the new version.